A purchasing lead at an electronics assembly plant has been told to get her team using Claude for supplier paperwork this week. Her company is on the Enterprise plan, and she wants to know what the first move is.

Anthropic gives two steps for starting with Claude for Manufacturing, the Claude plugin that drafts quotes, quality reports, and supplier requests from a company's existing systems. First, install the Claude for Manufacturing plugin, which is available on Team and Enterprise plans. Second, tell Claude:

```
Set us up.
```

The plugin she installs carries 17 skills and four connectors, for Autodesk Fusion, Infor, Microsoft 365, and Oracle NetSuite. If her team relies on a system outside those four, they can save regular exports to Microsoft 365, and Claude works from the files.